The self-hosted Agent Proxy (public beta) checks each Claude Code session's requests with Anthropic before forwarding them. When Anthropic allows a request, the proxy adds the credential that your organization saved for that request's host. Sessions in your self-hosted environment can therefore use internal APIs and tools without being handed your services' credentials. Two risks remain: a session can use whatever a saved credential can reach, and it can read a credential that a service repeats in its response. For those reasons, save tokens that are narrowly scoped and short-lived.